**I'm drowning in Slack DMs, and a colleague mentioned that an exec at Cyera has Claude handle his. What does it actually do, and does it reply by itself?**

That is Steve Klementowski, VP of AI at the cybersecurity company Cyera, who ran a Claude workflow to triage his direct messages. It reads his Slack messages and checks whether he has already replied. It also researches his calendar, Google Drive, Notion, past call recordings and Snowflake, and drafts responses. As Anthropic's Cyera case study describes it, the sending stays with him: Klementowski sends the drafted responses with a click. The case study reported that the workflow saved up to 30 minutes per run.